**Message order when tool results, a user comment and a harness notice all arrive together**

*Claude Sonnet 5.5 and Claude Haiku 5.5. What goes where?*

Append two messages:

1. One `user` message holding the `tool_result` blocks, followed by a `text` block with the user's words.
2. A separate mid-conversation system message (`role: "system"`) with your notice.

The notice and the user's words never share a block. Don't relay the user's comment as a system message either: both models are trained to resist prompt injection through tool results, so they can treat a system message placed right after a tool result as untrusted text and ignore it. On Claude Sonnet 5.5, also avoid sending a reminder after every tool result, because it can ignore your own instructions at that frequency.